**So at Solvely, Claude's benefits went only to students, not the staff?**

Staff benefited too. Anthropic's case study of Solvely.ai, an education company that builds on the Claude Platform, says the development team experienced efficiency gains. Solvely's product managers and designers reported that tasks that took five days were completed in one or two. The shorter turnaround allowed rapid iteration using Claude's feedback. The five-days-to-one-or-two figure is what those product managers and designers reported themselves. The case study separately lists a 5x increase in pair-coding productivity among Solvely's key results.